**I expected plain CRUD on organization users, so I wrote `users.create` and `users.delete`. Are those the right names in the Anthropic TypeScript SDK?**

Neither name is there. On `client.organization.users`, the method that takes a user out is called `remove`, and the resource has no create method. It has four methods:

```ts
// GET /v1/organizations/users/{user_id} -> OrganizationUser
client.organization.users.retrieve(userID);

// POST /v1/organizations/users/{user_id} -> OrganizationUser
client.organization.users.update(userID, { ...params });

// GET /v1/organizations/users -> OrganizationUsersPage
client.organization.users.list({ ...params });

// DELETE /v1/organizations/users/{user_id} -> UserRemoveResponse
client.organization.users.remove(userID);
```

Although it is named `remove`, that method does send an HTTP DELETE, and it returns a `UserRemoveResponse`. Both `retrieve` and `update` return an `OrganizationUser`, and `list` returns an `OrganizationUsersPage`.